**How do I disconnect a customer in Claude Platform OAuth if I don't have their token handy?**

You don't need one. The revocation endpoint in this beta service, `https://auth.claude.com/v1/oauth/revoke`, also accepts IDs. Send a `POST` with your client authentication parameters and exactly one of these:

- `connection_id`, an `ocon_` ID, to end that connection of your app.
- `user_profile_id`, a `uprof_` ID, to end every connection your app has on that user profile.
- `token`, an access or refresh token, to end the connection it belongs to along with all of that connection's tokens.

Access tokens from connections approved with the deprecated `org:billing_attribution` scope differ: sending one ends that token alone.

If your OAuth library adds `token_type_hint`, you can leave it in. `auth.claude.com` accepts the parameter and disregards it.